**List Workspace Rate Limits on three platforms**

List Workspace Rate Limits is the Claude API's beta organization endpoint `GET /v1/organizations/workspaces/{workspace_id}/rate_limits`, which reports the rate limits of one workspace. It can be called in three places, each with its own base URL and authentication method:

- At `api.anthropic.com`, with an Anthropic API key sent as a bearer token.
- On Claude Platform on AWS, at `aws-external-anthropic.$AWS_REGION.api.aws`, with AWS SigV4 request signing.
- On Google Cloud (Anthropic managed), at `claude.googleapis.com` under a project prefix, with a gcloud access token.

The endpoint path at the end of the URL is identical in all three cases.